**Q: On Max. Does the data export cover Claude Duet?**

Partly. For accounts on the Pro, Max, and Ultra plans, a Claude data export brings along three things from Claude Duet: your Duet chats, your working notes, and your scheduled tasks. Your files aren't in it. As a Max subscriber, you request it the same way as any individual user, by going to Settings > Privacy on the web app or Claude Desktop and clicking "Export data". If you need the files as well, don't count on the export to preserve them.